**`HTTPS_PROXY` without a scheme in Claude Code**

`HTTPS_PROXY` gives Claude Code the address of its HTTPS proxy and should hold a complete URL:

```bash
export HTTPS_PROXY=http://proxy.example.com:8080
```

With Claude Code v2.1.327 or later, some starts go ahead even when the value lacks `http://`. This applies where neither standard input nor standard output is a terminal, which is the case when Claude Desktop, an SDK, or cron starts Claude Code. Use the full URL regardless, even if a plain `host:port` value works in some of your sessions.